Kenji volunteers for an open-source project whose wiki is a set of markdown files, each divided by `## ` headings. To feed a Q&A bot that uses Claude on Vertex AI, he has been copying each headed part into a separate text file by hand.

A few lines of Python replace that work. The bot is a RAG (Retrieval Augmented Generation) pipeline, which retrieves document chunks into prompts, and splitting on headers is structure-based chunking:

```python
import re

def chunk_by_section(document_text):
    pattern = r'\n## '
    return re.split(pattern, document_text)
```

The pattern `r'\n## '` matches a newline followed by two hash marks and a space, and `re.split` breaks the document at each match, returning the pieces as a list. This method depends on the headers being there. It suits Kenji's consistently formatted wiki, while plain text files or PDFs might offer no such markers.